**Is Enterprise Frontier Safeguards GA yet?**

*A colleague told me Enterprise Frontier Safeguards on Claude Platform is generally available and has its own standalone terms. Is that right?*

No, Enterprise Frontier Safeguards is in beta. It is the feature under which Anthropic writes Safety Cases (requests to investigate a set of messages) to your own storage bucket. It's available under your agreement with Anthropic, such as the Internal use only terms, the Commercial Terms of Service (https://www.anthropic.com/legal/commercial-terms), and the Service Specific Terms (https://www.anthropic.com/legal/service-specific-terms). Look at the agreement your organization has with Anthropic to see which of these apply, and describe the feature as beta when you brief your team.